**I'm new to all this and I'd like to tweak what the demo agent is told to do in the claude-quickstarts webhook-demo. I went looking for a separate prompt file and a config file and can't find them. Where are they?**

They are one file. Inside `managed-agents/self-hosted-sandboxes/webhook-demo/` in anthropics/claude-quickstarts, the agent is defined in `agents/webhook-demo.md`. The frontmatter, the block of settings at the head of the Markdown file, is the agent's configuration. The prose in the file is the agent's system prompt. To change its instructions, edit the prose; to change its settings, edit the frontmatter. All five webhook-started providers (`cloudflare-containers/`, `cloudflare-worker/`, `daytona/`, `modal/` and `vercel/`) run this same agent.